# Questions and Answers: Scope, Writes and Breakage in the custom-connector Skill

These questions concern the `custom-connector` skill, part of Anthropic's Claude for Manufacturing plugin, which gets the plugin talking to manufacturing systems such as an ERP or MES.

**Why not connect every table or endpoint while the work is under way?**
Step 7 restricts the build to the entities that Step 2 defined when the need was scoped. The skill gives three reasons for keeping a connector narrow: it is easier to secure, it is easier to reason about, and it is far less likely to break when the vendor ships an update.

**Can the connector write back to the plant's system?**
It can only if a write has been granted. Read-only is the default. Claude proposes a write, names its scope, and waits for explicit approval before proceeding.

**Is a connector exempt from approval because it is plumbing rather than a document?**
No. Step 8 applies the plugin's ordinary draft-and-approve rule to every write path, and being infrastructure rather than a skill output earns no exception.

**What does the customer hear about failure?**
Step 12 tells Claude to say how the connector will break. It covers token expiry together with the renewal path, vendor API changes that come with no warning, and rate limits. Two warnings are tied to rungs of the skill's seven-tier access ladder: schema drift at Tier 4, the read-only database view, and task limits at Tier 5, the Zapier bridge.

**When is that explanation given, and why does the skill insist on it?**
It is given while the customer is still paying attention. The skill holds that a connector which fails silently is worse than having no connector.